The S&P Global earnings-preview-single skill illustrates its appendix citations with three S&P Capital IQ MCP functions: `get_financial_line_item_from_identifiers`, `get_prices_from_identifiers` and `get_capitalization_from_identifiers`. An appendix row names the function and key parameters behind a raw data point. The skill's examples use the ticker WMT:

```
S&P Capital IQ — get_financial_line_item_from_identifiers(identifier='WMT', line_item='revenue', period_type='quarterly', period='Q3 FY2026')
S&P Capital IQ — get_financial_line_item_from_identifiers(identifier='WMT', line_item='diluted_eps', period_type='quarterly', period='Q3 FY2026')
S&P Capital IQ — get_prices_from_identifiers(identifier='WMT', periodicity='day')
S&P Capital IQ — get_capitalization_from_identifiers(identifier='WMT', capitalization='market_cap')
```